A student writing her first Claude Code plugin has connected it to a live sensor feed over an always-open link, and she wants to know what happens on that link from the first moment to a dropout. Her server is a WebSocket MCP (Model Context Protocol) server, configured with `"type": "ws"`.

According to the plugin-dev toolkit's server types reference in anthropics/claude-plugins-official, the connection lifecycle has five stages:

1. Handshake: a WebSocket upgrade request opens the exchange.
2. Connection: a persistent bidirectional channel is in place.
3. Messages: they travel as JSON-RPC over WebSocket.
4. Heartbeat: keep-alive messages are sent.
5. Reconnection: it is automatic on disconnect.

The last stage answers her question about dropouts, although the reference's WebSocket best practices also list handling reconnection logic and buffering messages during disconnection.